Ingrid keeps several Claude Code sessions running, one per service, and lets them pass notes to each other. She works in auto mode, where a permission classifier evaluates actions, and she wonders whether a note from one session to another goes out unchecked.

Those notes are sent with the `SendMessage` tool. Claude Code 2.1.222 (August 4, 2026) improved auto mode safety on exactly this point: messages sent to other agent sessions via `SendMessage` were made subject to the permission classifier before dispatch.

The order matters for Ingrid's setup. In auto mode the evaluation happens first, and the message is not dispatched ahead of it. She can run `claude --version` on the sending machine to confirm it has 2.1.222 or later.